Is a discounted retry after a refusal available with Claude Fable 5.2 on Microsoft Foundry? The answer depends on who hosts the offering. Microsoft Foundry (hosted on Anthropic) lists Claude Fable 5.2 as supported in beta, and Microsoft Foundry (hosted on Azure) doesn't list it. The same split holds for Claude Fable 5.1, Claude Fable 5, Claude Mythos 5.2, Claude Mythos 5.1 and Claude Opus 5.6. The discount in question is fallback credit, a beta feature of the Messages API.